Batch processing is not available through Claude for Foundation Models. This Swift package, currently in beta, makes Claude a server-side language model in Apple's Foundation Models framework, where an app uses it through `LanguageModelSession` calls such as `respond(to:)` and `streamResponse(to:)`. The package exposes the Messages API capabilities that Apple's provider protocol can express, and batch processing has no representation in that protocol.